**The success path of `build-env.md`**

`build-env.md`, an example Claude Code plugin command in the plugin-dev plugin's command-development skill (anthropics/claude-plugins-official), has a part for the case where all validations pass. There it loads the configuration for the environment given as `$1`, runs the build script and the build validation script with inline bash, and asks Claude to report build status and any issues. `${CLAUDE_PLUGIN_ROOT}` is the portable path to the plugin.

```markdown
If all validations pass:

**Configuration:** @${CLAUDE_PLUGIN_ROOT}/config/$1.json

**Execute build:** !`bash ${CLAUDE_PLUGIN_ROOT}/scripts/build.sh $1 2>&1`

**Validation results:** !`bash ${CLAUDE_PLUGIN_ROOT}/scripts/validate-build.sh $1 2>&1`

Report build status and any issues.
```